In a crossword-hint app, the web page should show hints as they are written, while a daily email needs the finished text. The C# developer has started sketching two separate request classes, one for each path.

One type is enough in the Anthropic C# SDK. `MessageCreateParams`, used with `using Anthropic.Models.Messages;`, describes a Messages request to the Claude API:

```csharp
using Anthropic.Models.Messages;

MessageCreateParams parameters = new()
{
    MaxTokens = 1024,
    Messages = [new UserMessageParam { Content = "Hello, Claude" }],
    Model = Model.ClaudeOpus5_6,
};
```

`Model` names the model, `MaxTokens` is set to 1024 here, and `Messages` holds a `UserMessageParam` whose `Content` carries the prompt. For the email, the app passes the object to `client.Messages.Create(parameters)` and receives the full response. For the web page, it passes the same kind of object to `client.Messages.CreateStreaming(parameters)` and handles chunks as they arrive.